# Design note: a dashboard of Plugin sharing

**Goal.** Show administrators of a Claude Enterprise organization whom each member-owned Plugin is shared with, using List Plugin Shares (`GET /v1/organizations/plugins/{plugin_id}/shares`) from the Claude API's Plugins API. The API is not offered to Claude Platform (Claude Console) organizations or to organizations with HIPAA readiness enabled, so the dashboard cannot serve them.

**No revoke button.** Shares are read-only in the Plugins API. Giving a share and withdrawing one both happen in claude.ai, done by members. The dashboard displays shares and directs people to claude.ai for changes.

**Attribution.** Each listed share was given by the Plugin's `owner`, so the "shared by" label is the same for every row of one Plugin.

**Date column.** The column built from `granted_at` is titled "Last granted", not "First shared". When someone changes a share's role in claude.ai, the share is re-granted and its `granted_at` moves to the time of that change. The original time is no longer in the field. If the dashboard needs history, it has to keep the values it saw on earlier runs.

**Ordering.** The endpoint lists the most recently granted share first, whether it went to the whole organization, to an RBAC Group or to one member. The dashboard keeps that order.

**Organization-owned Plugins.** These have installation settings in place of shares, and the endpoint answers 404 for them. The dashboard skips such Plugins instead of calling the shares path.